The credential precedence chain of the Anthropic SDK has five levels, and the first level that yields a credential wins:

1. A constructor argument: API key, access token or credentials.
2. `ANTHROPIC_API_KEY` or `ANTHROPIC_AUTH_TOKEN`.
3. `ANTHROPIC_PROFILE`, which names a configuration profile.
4. The Workload Identity Federation environment variables: `ANTHROPIC_FEDERATION_RULE_ID`, `ANTHROPIC_ORGANIZATION_ID` and `ANTHROPIC_IDENTITY_TOKEN` or `ANTHROPIC_IDENTITY_TOKEN_FILE`.
5. The active profile, resolved from `<config_dir>/active_config` with a fallback to a profile named `default`.

Here `<config_dir>` is the SDK's configuration directory.